An inventory-planning assistant for florists builds its first request with one JSON library and its second with another. After a refusal from `claude-sonnet-5-5`, the retry on another model is rejected as not matching, and the developer suspects that the two libraries order keys and indent differently.

That suspicion can be set aside. When the API matches a fallback credit retry (beta, header `fallback-credit-2026-07-01`) against the refused request, key order and whitespace don't matter. The retry carries a token from the refusal so that caching isn't paid for twice, and a useful comparison logs four items:

1. the refused request's body
2. the retry's body
3. the refused request's `anthropic-beta` header
4. the retry's `anthropic-beta` header

The headers belong in the log because a beta sent on only one request can fail the match with the same message as a body difference. Removed thinking blocks are another cause to check.